**Why do I keep getting bland, textbook-style answers when I ask an AI about my experiments?**

The likely cause is missing context. AI Fluency for Scientists (beta), a Claude Academy course for life scientists, explains that AIs tend to give generic answers unless they know something about your work. The fix has two parts. Tell the AI about your research, your methods and your goals, and then make that context persist between sessions so you aren't starting over each time. The part of the course devoted to this leaves you with an AI that already knows those three things, along with five experiments to try with it.